A mistyped subagent name used to go unreported when launching a background Claude Code session with `claude --bg`, because the session ran with the default agent. From v2.1.191, an `--agent` value matching none of your subagents made the session exit at once with an `--agent '<name>' not found` error. Choosing an agent for the research-preview agent view dates from v2.1.157, when dispatched sessions started honoring the `agent` setting and `claude agents` started accepting `--agent`.